**Q: Support-ticket agent on Claude. It sees customer files, has zero payment tools. Skip the payments prompt block?**

Keep it. Anthropic recommends its payments and financial records block for the system prompt even when no payments are involved, because the first three sentences apply to any agent that handles customer records:

```text
Do not copy full account numbers, full card numbers or full government ID numbers into files, messages or notes unless the task needs them in full. Check who will read the result before you include any of these. Use the last four digits where a reference is enough.
```

These tell Claude to leave full numbers out unless the task requires them, to check the audience first, and to cite four digits when a reference suffices. Test the block on your own tasks, since it can change how Claude handles ordinary work.